`claude-code-plugins` is a plugin marketplace kept in the `anthropics/claude-code` GitHub repository. A marketplace is a place from which Claude Code users install plugins with the `/plugin` command. This one still lists Anthropic's plugins, but it installs them from a different repository, `anthropics/claude-plugins-official`, which is where Anthropic develops them.